**Q: How do I create the folders on a Docker Compose host I'm adding to a Claude Enterprise MCP tunnel? Any traps?**

Create the deployment directory with its `config` folder, then the `data` directory, which gets mode `0700` with owner and group `65532`:

```bash
mkdir -p mcp-tunnel/config && cd mcp-tunnel
sudo install -d -m 0700 -o 65532 -g 65532 data
```

The `.env` file goes in the same deployment directory, with values taken from the first host's file.

The trap is the name. Before running these commands, check whether the host already runs a tunnel stack from a directory named `mcp-tunnel`. If it does, use another install name. Reusing the name replaces that stack's containers and can overwrite its files.